Report depth is one optional question in group 5 of the onboarding interview for Anthropic's Claude for Manufacturing plugin. It asks whether write-ups of an NCR (nonconformance report) or an 8D should put the summary first with the detail behind it, or give the full detail straight away. The answer is recorded as `summary-first` or `full`, and deferring the question means `full`.